**I copied Anthropic's lazy-auth MCP example server. Can I ship `isTokenValid()` as it is?**

No. In the Express lazy-authentication example, `isTokenValid()` is only a stub, and your server needs real verification in its place. There are two approaches:

- **Validate the JWT.** Check its signature, confirm `iss` matches your authorization server, confirm `aud` equals the `resource` value advertised in your protected resource metadata (the document naming your MCP endpoint), and check `exp`.
- **Use token introspection.** Query your identity provider as defined in RFC 7662.

Reject tokens issued for another service, and return `false` for any token that fails. Avoid throwing: if `isTokenValid()` throws, the example answers `500` even for public tools, and Claude starts sign-in only on a `401`.